Priya maintains an MCP server that looks up warehouse stock. It answers correctly when she tries one request by hand, but she has no idea how it copes when many requests arrive together or keep arriving for a long stretch. Her plan was to open several terminal windows and fire commands as fast as she could.

The MCP Inspector, the reference developer tool for testing and debugging MCP servers, covers this need through load testing. It can apply concurrent load, meaning requests in parallel, and sustained load, meaning traffic that continues over time, which matches both of her worries.

The Inspector ships as the package `@modelcontextprotocol/inspector` and runs through `npx` without installation, on Node.js 22.23.4+, 24.22.1+, or 26.12.1+. She can open the web client, one of the places load tests run from, against her local stdio server:

```bash
npx @modelcontextprotocol/inspector node path/to/server/index.js
```